A gateway engineer at a design agency notices an unfamiliar block at the top of the system prompt in requests from Claude Desktop on 3P. It looks like clutter to him, so he drafts a rule to strip it before the LLM gateway passes requests on to the provider.

That block is the attribution block, which Claude Code puts first in the `system` array. It appears because sessions in the Claude and Code tabs run on Claude Code. On models with preserved thinking, where the provider ties each thinking block to the content that preceded it, the gateway must forward request content unchanged. Three fields have to reach the provider as the session sent them:

* `system`, with the attribution block included
* `tools`
* `messages`

He deletes the stripping rule, since the provider can reject a request whose earlier content no longer matches the thinking blocks that the session sends back.